Fast mode on Claude in Microsoft Foundry is tied to dedicated model IDs, each carrying a `-fast` suffix:

| Model | Fast mode model ID |
| --- | --- |
| Claude Fable 5.2 | `claude-fable-5-2-fast` |
| Claude Mythos 5.2 | `claude-mythos-5-2-fast` |
| Claude Opus 5.5 | `claude-opus-5-5-fast` |

A request obtains the higher output tokens per second by going to a deployment of one of these models. The `speed` parameter is not included, since the deployment sets the speed.